Choosing which seat tier new Claude for Government members begin on became possible for self-managed seat tiers in release 2026.10.01.1, and for Anthropic-managed tiers in release 2026.11.05.1. The later release warned that a full tier leaves a new member who signs in without a seat, and that directory sync (SCIM) then neither adds nor re-enables them. The option used for this choice is **New members start here**.